**Filtering an agent's search results by host**

To keep certain sites, subdomains included, out of the search results a Claude Managed Agents agent receives, list them in `blocked_domains`. To do the reverse and admit results only from chosen sites and their subdomains, use `allowed_domains`. Pick one approach, because the two fields cannot be combined. Either goes on the `web_search` override in the `configs` array of `agent_toolset_20260401`, the toolset of built-in agent tools, when calling the beta endpoint `POST /v1/agents` with `anthropic-beta: managed-agents-2026-04-01`.

```json
{
  "type": "agent_toolset_20260401",
  "configs": [
    {"name": "web_search", "blocked_domains": ["ads.example.com"]}
  ]
}
```